Campaign Monitor's plugin for Claude drafts campaigns from requests like "Draft a win-back email for inactive subscribers in our brand." It builds the email using the user's brand colours and fonts, and it sets both the subject line and the preview text. The finished email is saved as a draft, which the user then reviews and sends in Campaign Monitor.